The `max_uses_exceeded` code belongs to direct calls of Claude's web search tool. If Claude calls web search directly more times than the tool's `max_uses` limit allows, the Messages API returns a `web_search_tool_result` that is an error carrying this code. Searches made from code execution, as happens with dynamic filtering on `web_search_20260209` and later, hit the limit differently: going over it makes the code execution run end with an error.